`user-profiles` is a Messages API subcommand of Anthropic's `claude-api` Agent Skill. It changes your code to create user profiles and attribute requests for the end customers who use Claude through your product. The subcommand is available in the skill as bundled with the latest version of Claude Code, where you invoke it like this:

```text
/claude-api user-profiles
```